**Q: I assumed the Claude Code extension panel in VS Code runs on my host while the terminal version runs in the dev container, so I'd have two separate configs to maintain. Is that how it works?**

That isn't the case. When VS Code is connected to a dev container (a Docker container that holds your project's development environment), you have two ways to use Claude Code: the Claude Code extension panel, or running `claude` in the integrated terminal. Both run inside the container, and both share the same `~/.claude` configuration.

You have one configuration to look after, and you can pick whichever interface you prefer. Either way, Claude Code sees the container's files, dependencies and tools.